**Weighing a partial exemption from inspection**

A museum's IT lead is willing to let the decrypting web gateway watch the installation of an MCP tunnel for Claude Enterprise, but she wants it to see no more than that. The tunnel will link Claude to the collection catalog's MCP server.

The matching choice is to exempt the tunnel client from TLS inspection. The forward proxy then sees only the setup component's requests and its setup token, and the connect token stays hidden. The setup token remains readable, and its holder can add or revoke a certificate authority (CA) on the tunnel.

She has two costs to accept. First, two hostnames need an exemption on the forward proxy. Second, Tenant Restrictions, which enforce network-level access control, don't apply to the exempt connections, because those connections carry no Tenant Restrictions header. The alternative, inspecting all connections, suits only a proxy that she trusts with both tokens.